**Q: Why wrap `confirm` in a factory function? I'd rather build it once at module level and reuse it.**

The wrapper exists because the callable holds state. In Anthropic's example for the browser toolset class (beta, Claude Python and TypeScript SDKs), `confirm` is the approval callable, and it records what a person has approved in a `granted` set. The factory `make_confirm()` (`makeConfirm()` in TypeScript) creates that set, so every call to it yields a callable with no approvals. One module-level callable would carry its approvals to every toolset that used it.

Call the factory once per toolset, and create a separate toolset for each user:

```python
# MyBrowser is your driver class; url_policy is your URL check
def new_browser(backend):
    return MyBrowser(
        backend,
        configs={"javascript_exec": {"enabled": True}},
        confirm=make_confirm(),  # fresh, empty approvals
        url_policy=url_policy,
    )
```